**When Claude's code execution calls web search and processes the results, my Messages API response still carries all the raw result blocks. Can I drop them?**

Yes, with the optional `response_inclusion` parameter on `web_search_20260318` or `web_fetch_20260318`. It applies when a completed `code_execution` call in the same turn consumed the result. The default, `"full"`, returns the complete content. `"excluded"` removes the nested `server_tool_use` block and its result block entirely, as a pair.

```json
{
  "type": "web_search_20260318",
  "name": "web_search",
  "response_inclusion": "excluded"
}
```

Two cases ignore the setting. Results from direct calls always come back in full, and so do results from `code_execution` calls that paused before completing. They are kept so that you can send them back on the next turn.